A nightly job at a logistics firm sends several asynchronous requests to Claude, then shuts down the client in its cleanup step. Following an upgrade, the developer on call finds that the last few requests fail with `RejectedExecutionException`.

The cause is a change to client shutdown in the Anthropic Java SDK. Version 3.12.0 (2026-11-20) made an async call that is still in flight when the client is closed fail with `RejectedExecutionException`. The same release moved async requests and their chained callbacks to a dedicated pool of up to 64 threads and added the `completionExecutor` option for supplying a different executor.

The job needs a change of order. It should wait for every future returned by the async calls to complete and close the client only afterwards. Where an early close is intentional, the code should expect that exception from unfinished calls.